Assuming Anthropic runs the comparison, an engineer at a shipping-quote automation company exports the client roster to a spreadsheet and hunts for an upload endpoint. She can't find one.

The comparison for Enterprise Frontier Safeguards (EFS) works the other way around. The platform downloads Anthropic's eligibility list and matches its customers against it on its own systems. The check sends Anthropic neither the customer list nor the name of any customer.

She has two ways to do the matching. One is to run the matching script, which the Anthropic account team provides along with its instructions. The other is to take the rules in those instructions and apply them with the company's own tools. Either way, only clients who have a direct agreement with the company can be eligible.